# `timeout` in the self-hosted Stop hook settings

`timeout` bounds how long the Stop hook may run on a Claude Code self-hosted runner (public beta, Team and Enterprise plans). The reference settings give it 10 seconds:

```json
{
  "type": "command",
  "timeout": 10,
  "command": "\"$CLAUDE_CONFIG_DIR/hooks/stop-hook-nudge.sh\""
}
```

On a large checkout, raise the value and restart the runners. The `git status` call in `stop-hook-nudge.sh` skips `core.fsmonitor`, so it can take longer than 10 seconds. A hook that times out ends the turn with no prompt to commit and push.